**FAQ: pulling per-customer usage from the Usage and Cost Analytics API**

These answers are for apps that use Linked billing, a feature of Claude Platform OAuth (a Beta Service whose endpoints, parameters and behavior can change). In Linked billing, each customer has a user profile (`uprof_…`) in your organization, and requests can be billed to the customer's own Claude organization.

*Can my server get usage by customer without opening the Console?*
Yes. The Usage and Cost Analytics API reports usage per user profile.

*Does it leave out requests that the customer paid for?*
No. It counts them together with the requests you pay for, just as the User profiles page in the Claude Console does.

*Which credential does it take?*
An Admin API credential. An Admin API key works, and so does an OAuth access token with the `org:admin` scope.

*My app's operator service account already has a token. Can I reuse it?*
Don't. Its federation rule grants `workspace:developer` by default, not `org:admin`. Don't add `org:admin` to it either, since that scope opens the entire Admin API.

*How do I get exactly one row per customer?*
Call either the usage endpoint or the cost endpoint, make `user_profile_id` the only grouping, and omit `time_bucket_width`.

*A customer is missing from the results. Why?*
A profile appears only if it had usage within the time range you asked for.

*One row has `user_profile_id` set to null. Whose is it?*
That row isn't tied to a profile. It collects usage that named no profile, plus usage metered outside requests. Code execution container time is one example of the second kind.